`Elicitation` and `ElicitationResult` are Claude Code hook events nested inside MCP tool execution. `Elicitation` fires when an MCP server requests user input during a tool call. `ElicitationResult` fires after the user responds to that request, before the response is sent back to the server. A hook is a user-defined handler that Claude Code executes automatically when its event fires.